The `/v1/user_profiles` endpoints arrived on October 20, 2026 with the launch of user profiles on Claude Platform. With user profiles, a developer could identify to Anthropic the end customer that each API request was for. The benefit went to those operating a platform or gateway, or reselling API access: a safety enforcement action could then apply to a single end customer instead of the entire organization. The SDK and the `ant` CLI supported the new endpoints.